Executives asking for a report on Claude Code, or for evidence before it is extended to more teams, need numbers such as sessions, commits, pull requests and estimated costs. An organization can export that data, shape it into management reports and executive dashboards, and use it to justify and grow internal adoption. The export comes from the Claude Code Analytics API, Anthropic's Admin API endpoint for daily aggregated Claude Code usage.